**Q: My input strings have no database keys or names. What should I use as IDs for a Claude Message Batch so the outputs can be traced back? (Python)**

Use each item's position in the list. With `enumerate()`, every request gets a `custom_id` such as `classify-0` or `classify-1`, written as `custom_id=f"classify-{i}"` inside `for i, text in enumerate(items_to_classify)`. The Message Batches API returns that ID with each result, so it works as a dictionary key:

```python
results = {}
for result in client.messages.batches.results(batch.id):
    if result.result.type == "succeeded":
        msg = result.result.message
        results[result.custom_id] = next(
            (b.text for b in msg.content if b.type == "text"), "")

for custom_id, classification in sorted(results.items()):
    print(f"{custom_id}: {classification}")
```

The number in the ID points to the source text: `classify-2` answers `items_to_classify[2]`. The final loop prints the pairs sorted by ID.